**Letting Claude reach GitHub, Datadog or an internal API from Slack**

For Claude to work with GitHub, Drive, Datadog or a company's own API from a Slack channel, it needs both a path to that system and credentials for it. Claude Tag provides these through connectors. The person who sets one up determines where it happens: a channel manager uses the Configure page of a channel assigned to them, while Owners and Claude Tag admins work in the **Claude's connectors** tab and in bundles, both found under **Claude's access**.